Discord refuses messages over 2000 characters, so the Claude Code Discord plugin divides long responses into chunks, and 2000 is the highest split threshold that can work. The threshold itself is set by the `textChunkLimit` key. Where each break falls is a separate choice: the `newline` strategy favors breaks between paragraphs, and the `length` strategy cuts at the exact limit. Those two strategies are the values of `chunkMode`, and both keys are changed with `/discord:access set <key> <value>`.